Structured outputs in the Claude API hold Claude's output to a JSON schema, but some parts of JSON Schema are unsupported. Recursive schemas are one. Numerical constraints (`minimum`, `maximum`, `multipleOf`) and string constraints (`minLength`, `maxLength`) are two more. Complex array constraints are also outside what the feature supports.